# How to build and start the computer-use-demo for end-to-end checks

The computer-use-demo directory in Anthropic's claude-quickstarts GitHub repository includes a Claude skill named `verify`, stored at `computer-use-demo/.claude/skills/verify/SKILL.md`. It tells Claude to confirm a change by building the demo's Docker image, running it, and driving the Streamlit app inside the container headlessly with Playwright. The steps below get the container ready for that.

**1. Build the image** from the `computer-use-demo` directory:

```sh
docker build . -t computer-use-demo:verify
```

Expect several minutes the first time. A cold build installs apt packages and LibreOffice and compiles Python through pyenv. Later builds that touch only source files finish in seconds, because the `requirements.txt` layer is cached on its own.

**2. Remove any earlier container and start a new one**, detached and named `cu-verify`:

```sh
docker rm -f cu-verify 2>/dev/null
docker run -d --name cu-verify \
  -e ANTHROPIC_API_KEY=$ANTHROPIC_API_KEY -e WIDTH=1024 -e HEIGHT=768 \
  -p 18501:8501 -p 18080:8080 -p 16080:6080 computer-use-demo:verify
```

Passing `ANTHROPIC_API_KEY` matters for the UI as well as for the API. With the Anthropic provider selected, the sidebar will not render the chat until its API key field is non-empty, and the container's environment variable fills that field in advance.

**3. Wait for Streamlit.** Poll Streamlit's health endpoint on host port 18501 once a second until it answers:

```sh
until curl -sf localhost:18501/_stcore/health >/dev/null; do sleep 1; done
```

When the loop exits, the app is up and a Playwright session can connect to it on port 18501.